**Which Anthropic tools can I use on Claude Models on Google Cloud (Anthropic managed)?**

This offering, the Anthropic-run Claude API that you reach through a Google Cloud project, makes these tools available for the Messages API without a beta label:

- Bash tool
- Text editor tool
- Code execution tool
- Computer use tool
- Browser use tool
- Memory tool
- Tool search tool
- Web search tool, with dynamic filtering
- Web fetch tool, with dynamic filtering

Web domain restrictions are supported as well. Three related items are beta: the advisor tool, the browser and computer use SDK toolsets, and the memory tool helpers. Note the split: the computer use, browser use and memory tools themselves aren't beta, while their SDK toolsets and helpers are. Check **Availability** on each tool's page for supported models.